**Unpaused my deployment ten minutes ago and nothing has run. Broken?**

Probably not. Unpausing a scheduled deployment in Claude Managed Agents (beta) doesn't start anything on the spot; it resumes the cron schedule from the next scheduled occurrence. In the Python SDK:

```python
client.beta.deployments.unpause(deployment.id)
```

Suppose the expression is `"0 20 * * *"` in `America/New_York` and you unpause at noon. The first run comes at 8:00 PM local time that evening. Triggers that fell inside the paused period are not backfilled, so three evenings spent paused mean three runs that never happen. When you need a session immediately, call `client.beta.deployments.run(deployment.id)` to start a manual run.